Writing a tool's JSON schema by hand is avoidable for Rust developers calling the Claude API. With the beta Anthropic Rust SDK, a struct stands in for the schema: its fields and doc comments are what `schemars` reads to generate one. After adding the `serde::Deserialize` and `schemars::JsonSchema` derives, pass the struct as the type argument of `Tool::for_type`, and hand the resulting tool to the parameter builder's `add_tool()`.

```rust
// cargo add anthropic schemars serde --features anthropic/schemars,serde/derive
#[derive(serde::Deserialize, schemars::JsonSchema)]
struct GetWeather {
    /// The city to look up
    city: String,
}

let params = MessageCreateParams::builder()
    .model(Model::ClaudeOpus5_6)
    .max_tokens(1024)
    .add_tool(Tool::for_type::<GetWeather>("get_weather").description("Get the weather in a city"))
    .messages([MessageParam::user("What's the weather in Paris?")])
    .build();
```